`passWord` is the passcode key in the Zoom Meeting SDK Web Client View, used with `ZoomMtg.join`, and it is spelled with a capital W:

```
passWord
```

The Meeting SDK Signature Playbook in the partner-built Zoom plugin for Claude flags it as a Web-specific gotcha. If the meeting has a passcode and this key is missing or misnamed, the join fails in a way that looks like authentication trouble.